**I assumed Windsurf picked Claude mainly because it can keep track of a long coding session. Is that right?**

Yes. According to Anthropic's case study, Windsurf chose Claude specifically for its ability to understand and reason about long sequences of development activity. The case study ties this to Claude's extensive context window, which is the amount of material the model can consider at once. That window lets Cascade, Windsurf's AI coding agent, stay aware of everything that has happened in a development session. Cascade then uses this history to make better decisions about what to do next.